**Exchanges failing after a cluster rotates its signing key**

When a Kubernetes cluster rotates its service account signing key, pods using Workload Identity Federation for the Claude API fail their token exchanges with a signature error if the federation issuer holds pasted (`inline`) keys. The remedy is to retrieve the current keys:

```bash
kubectl get --raw /openid/v1/jwks
```

Next, update the federation issuer with the contents of the returned `keys` array, without the `{"keys": [...]}` wrapper. This kind of disagreement between registered keys and signing keys is a JWKS key mismatch, which causes failed exchanges more often than anything else on the Kubernetes side.